**`BetaBrowserReadPageConfig` and related config objects**

`BetaBrowserReadPageConfig` is the object that holds config overrides for the `read_page` browser tool in the Claude Platform's beta Messages API. Other browser tools have counterparts of their own. `BetaBrowserReadNetworkConfig` holds the overrides for `read_network`, `BetaBrowserRightClickConfig` holds them for `right_click`, and `BetaBrowserScreenshotConfig` holds them for `screenshot`. These config objects are separate from the tools' input types, such as `BetaBrowserReadPageInput`.